# Troubleshooting the TypeScript Agent SDK: unexpected denials, dropped servers, missing previews

**A tool call is denied although `canUseTool` returned `allow`.**
Read the end of the denial message for this sentence:

```
updatedPermissions may hold at most 4096 updates, rules and directories in all.
```

It means that the permission callback returned too much in `updatedPermissions`, so Claude Code treated the result as invalid and denied the call. The count is not the array's length: every update is one item, and every entry inside an update's `rules` or `directories` list is another. One update holding 4,096 rules comes to 4,097 items and fails. Return 4,096 items or fewer. The field can also be omitted, because the allow result requires only `behavior: "allow"`. Its `updatedInput` (a `Record<string, unknown>`), `updatedPermissions` (a `PermissionUpdate[]`), `toolUseID` and `decisionClassification` fields are all optional.

**MCP servers disconnect after a tool policy change.**
A running session changes or lifts an in-process MCP server's tool policy (Agent SDK v0.3.301 or later) when the server's config is passed to `setMcpServers()` with a new `tools` value. If that call leaves out your other in-process servers, or a server that an earlier `setMcpServers()` call added, it disconnects them. Include all of them in the call. The new policy applies from Claude's next call to that server's tools.

**`AskUserQuestion` options have no `preview`.**
Previews are opt-in. `ToolConfig`, the type that configures built-in tool behavior, has a field `askUserQuestion.previewFormat`, and Claude emits no previews while it is unset. A value of `"markdown"` or `"html"` turns on the `preview` field and fixes its content format. This is a `ToolConfig` value that asks for Markdown:

```typescript
{ askUserQuestion: { previewFormat: "markdown" } }
```